**Need Opus 5.6 or Sonnet 4.6 summaries inside Bedrock**

A team on Amazon Bedrock that wants to request summaries from Claude Opus 5.6 or Claude Sonnet 4.6 can do so by calling the InvokeModel API and putting the `compact-2026-09-04` beta in the request body. The same path covers Claude Opus 4.6, 4.7, 4.8, 5 and 5.5; Claude Sonnet 5, 5.5 and 5.6; Claude Haiku 5.5; Claude Fable 5, 5.1 and 5.2; and Claude Mythos 5.1 and 5.2, though not Claude Mythos 5 or Claude Mythos Preview. This is the on-demand compaction beta on Amazon Bedrock (bedrock-runtime).